After updating Claude Desktop on third-party (3P), the operations manager of an architecture studio asks Claude to hand a drawing to one of the studio's connected servers, and the file does not go. Nobody has changed any settings yet.

That is the default. Sending files to managed Model Context Protocol (MCP) servers and saving files from them are each off until turned on, and each direction has its own setting:

- `mcpFileUploadsEnabled` turns on sending.
- `mcpFileDownloadsEnabled` turns on saving.

To send the drawing, the studio needs the first setting. To save a file that the server returns, it needs the second. Each setting applies to every http server in `managedMcpServers` at once, so Anthropic says turning on either one is only for setups where admins trust each of those servers. Transfers require version 19.28495.1 or later and do not work in SSH or WSL sessions.